While auditing a travel-itinerary agent on Claude Opus 5.5, a developer sees a line marked `!` in the output of `prefix_diff.py`, the preserved-thinking migration script that compares consecutive captured requests. She assumes it is a lint-style notice and plans to skip it.

That line is the chain line, printed as `CHAIN-BREAK`, and it reports a real break. It counts toward the script's exit status. It appears when turns that were already sent return with their `thinking` blocks changed in a way the Claude API rejects, such as one block missing from the middle of the sequence or blocks in a different order. Messages that were summarized but left unremoved trigger it as well.

Her next step is to read the agent's history code for anything that filters or reorders thinking blocks, or keeps summarized messages in the request.